A developer placing a new program under the GNU General Public License can fill in a ready-made notice with five parts. These are the program's name and a brief description, a copyright line with year and author, a statement that it is free software redistributable and modifiable under "either version 3 of the License, or (at your option) any later version", a no-warranty statement, and a pointer to https://www.gnu.org/licenses/. The template is in GPLv3's appendix, "How to Apply These Terms to Your New Programs", which anthropics/skills includes in its third-party notices.